**Good and bad agent names in the agent-development skill**

`code-reviewer`, `test-generator`, `api-docs-writer` and `security-analyzer` are the four names that the plugin-dev agent-development skill offers as good examples for the `name` field of a Claude Code plugin agent. It pairs them with four bad examples, each with a reason: `helper` is too generic, `-agent-` starts and ends with a hyphen, `my_agent` uses an underscore, which is not allowed, and `ag` is too short at fewer than 3 characters.